A lab-results dashboard runs in a Claude API organization that has HIPAA readiness enabled. After a developer adds code execution to the request, calls fail with HTTP status 400:

```json
{
  "type": "error",
  "error": {
    "type": "invalid_request_error",
    "message": "The requested features are not available for HIPAA-configured organizations: code_execution."
  }
}
```

In a HIPAA-enabled organization, this error means the request includes features that aren't eligible under HIPAA readiness. The message names what the API refused, here `code_execution`. The developer removes the named features from the request and retries.

HIPAA readiness is enforced at the organization level. If the company also has a workload that needs the refused feature and doesn't require HIPAA readiness, that workload goes in a separate organization.